**"Require this organization in Claude Desktop" and leftover profile keys**

The **Require this organization in Claude Desktop** setting doesn't remove a managed profile from the **Which organization do you want to work in?** question. After a device moves to the Enterprise Admin Console, admins should therefore remove the inference provider and bootstrap keys from its managed profile (the macOS configuration profile, Windows registry policy, or Linux managed settings file). While those keys stay, users can go back to the profile's configuration from the account menu or from the sign-in screen.